**On-call question: our GCP workload's federated login to the Claude API started failing overnight. The app logs only say "Authentication failed". Is there a server-side record of why?**

There is, and it lives in the Claude Console. When a Workload Identity Federation (WIF) exchange is denied, the response is a `401` `authentication_error` with the message `Authentication failed`. That error is opaque, so your application logs will not reveal the cause no matter how closely you read them.

Open the authentication history page at `https://platform.claude.com/keys/workload-identity?tab=history` and look up the deny reason there. For Google Cloud workloads, the cause seen most often on the Google side is an identity token without the `email` claim, which you fix by adding `format=full` to the metadata server request.